After a merger, an online craft marketplace owns a Ruby storefront that reaches Claude through Amazon Bedrock and a Java seller tool that uses Microsoft Foundry. The architect wants both to stop hand-coding the back-and-forth of tool calls.

Both can adopt the tool runner, which executes tools for Claude and manages the conversation. Anthropic includes it in seven SDKs: Python, TypeScript, C#, Go, Java, PHP, and Ruby.

Its status is beta on each platform that supports it:

- Claude API
- Amazon Bedrock
- Amazon Bedrock (bedrock-runtime)
- Claude Platform on AWS
- Claude Models on Google Cloud (Anthropic managed)
- Claude Models on Google Cloud (Google managed)
- Microsoft Foundry

Ruby and Java appear among the SDKs, and Bedrock and Foundry among the platforms. The architect's plan should record that both services would depend on a beta feature.